**Our MCP server shares a machine with a few other services. If I allow that host in self-hosted Claude Managed Agents, are the other ports reachable too?**

Yes, unless you name the port. An entry in `mcp.allowed_hostnames` without a port lets anyone who can save an agent point that agent at any port on the host. For a host that runs services besides the Model Context Protocol (MCP) server, write the port into the entry in the settings file:

```yaml
mcp:
  allowed_hostnames:
    - mcp.example.com:443
```

Apply the change after editing. Note that the separate `mcp.private_hostnames` list, used for names that resolve to private addresses, takes the hostname without a port.